**The output format block of `moderate_message_with_definitions`**

`moderate_message_with_definitions`, Anthropic's Python moderation function for the Claude API, parses Claude's reply with `json.loads`, so its prompt ends by fixing the output format. The braces are doubled because the prompt is an f-string:

```python
format_excerpt = f"""Respond with ONLY a JSON object, using the format below:
{{
  "violation": <Boolean field denoting whether the message should be moderated>,
  "categories": [Comma-separated list of violated categories],
  "explanation": [Optional. Only include if there is a violation.]
}}
Do not include markdown formatting or code fences in your response."""
```

`violation` is a Boolean, `categories` lists what was violated, and `explanation` appears only on a violation.